Midway through assembling a long grant application, a nonprofit's Claude Fable 5 agent finishes a cover letter that the director must read word for word. Right now the only way to hand it over is to end the turn, which stops the remaining work.

A send-to-user tool fits long, asynchronous agents like this. It is a client-side tool that delivers a message verbatim while the turn continues:

```json
{
  "name": "send_to_user",
  "description": "Display a message directly to the user. Use this for progress updates, partial results, or content the user must see exactly as written before the task finishes.",
  "input_schema": {
    "type": "object",
    "properties": {
      "message": {
        "type": "string",
        "description": "The content to display to the user."
      }
    },
    "required": ["message"]
  }
}
```

The app renders `message` in its UI and returns a simple acknowledgement as the tool result. Tool inputs are never summarized. Claude Fable 5 rarely calls the tool unless the system prompt tells it to.